**Can I put our corporate caching proxy in front of the Access Transparency log endpoints to cut down on requests?**

No. Keep shared caches away from the transparency log endpoints of the Compliance API, which live under `https://api.anthropic.com/v1/compliance/transparency_log/` and are in beta. The transparency log is the signed, append-only record of your organization's Access Transparency events, and only the client that made a request may cache the response.

The headers state this. Every `Cache-Control` value on these endpoints includes `private`, and responses also carry `Vary: x-api-key`. Any caching therefore belongs inside the client itself, such as your verifier. Even there, only full tiles and full entry bundles are cacheable, because all other responses are marked `no-store`.